**The `anthropic-beta` header is supposedly identical on Claude Models on Google Cloud (Anthropic managed). So a limited beta we use today keeps working if I send the same header?**

The header works the way it does on the Claude API, but sending it isn't the same as having access. Some betas are limited to selected organizations, and that access belongs to the organization that was selected.

Setting up Claude Models on Google Cloud (Anthropic managed) creates a new Anthropic organization, separate from the one your company already uses. It doesn't inherit the old organization's place in a limited beta and needs the same access itself. Before moving code that depends on such a beta, get that access in place for the new organization, and check that the feature is available on this platform at all.